# Decision guide: restricting the built-in browser in Claude Desktop

Administrators have three controls over external browsing in the Browser pane, the tabbed browser in Claude Desktop's Code tab.

| Goal | Control |
|---|---|
| Allow or block specific sites | The site allowlist and blocklist of the Claude in Chrome extension |
| Let users keep browsing, without Claude's tools | `browserExternalPageTools` managed setting |
| Block external sites for users and Claude | `disableBrowserExternalNavigation` managed setting |

**Site lists.** The Browser follows the same allowlist and blocklist controls as the extension. An organization that already configured them for the extension gets them in the Browser automatically.

**`browserExternalPageTools`.** With tools disabled, users still visit external sites, but Claude's tools can't read those pages or act on them.

**`disableBrowserExternalNavigation`.** A value of `true` blocks all external navigation, and allowlisted sites are no exception. In the Code tab, localhost dev servers and file previews continue to work, although HTML previews in SSH and WSL sessions stop running scripts.

**Check the effect on Cowork and chat before choosing.** Cowork, which handles longer agentic work, and chat use the same built-in browser as the Code tab, and each key restricts more there:

- `browserExternalPageTools` set to `"disabled"` stops Claude's tools from opening, reading or acting on pages, localhost pages included. Users can still browse on their own.
- `disableBrowserExternalNavigation` set to `true` turns the built-in browser off for users and Claude, localhost pages included.

**Neither key restricts the extension.** Claude in Chrome stays on when either one is set. To restrict it, use the Claude in Chrome admin controls.